Fable and Mythos models both support Claude Platform's web search tool, which supplies real-time web content. The Fable IDs are `claude-fable-5-2`, `claude-fable-5-1` and `claude-fable-5`. The Mythos IDs are `claude-mythos-5-2`, `claude-mythos-5-1`, `claude-mythos-5` and `claude-mythos-preview`. One condition applies to the last: Claude Mythos Preview has web search on the Claude API, Claude Models on Google Cloud (Google managed) and Microsoft Foundry.